**Which address to give for an MCP server**

An agency's Model Context Protocol (MCP) server might be reachable both at its real endpoint and through an address that forwards there. When adding the server as a connector in Claude for Government, the administrator enters the one where the server itself responds and avoids the redirecting one. The address has to start with `https://`. It goes in the connector's **Server URL** field, which identifies the server's MCP endpoint.